Three documents sit on a junior product counsel's desk: a broad statute on personal data, a rule aimed only at schools, and a text about automated decisions. He is unsure whether they are the same sort of law.

The reg-gap-analysis skill, part of the privacy-legal plugin in Anthropic's claude-for-legal repository, uses rough categories that separate them. A baseline data-protection or privacy law gives broad coverage of a jurisdiction's personal data practices, which describes his first document. A sector-specific overlay applies to a field such as health, finance, children, education or employment, and the schools rule belongs there. An AI-specific regime deals with transparency, impact assessments or governance for automated decision-making, which fits the third.

These are three of the skill's six categories. Placing a regulation in one tells Claude where to direct research, and the currently operative requirements still have to be looked up before drafting.